**First-day checklist: getting a developer machine ready to call Claude**

This checklist uses CLI sign-in, the Claude API authentication method meant for your own computer as you work. It relies on the `ant` command-line tool and an account in the Claude Console (`platform.claude.com`). Requests made this way act as you and are scoped to one workspace.

**1. Install `ant` in one of three ways.**

The install script runs on macOS, Linux, and Windows Subsystem for Linux (WSL):

```bash
curl -fsSL https://platform.claude.com/install/ant.sh | sh
```

Homebrew is an option on macOS:

```bash
brew install anthropics/tap/ant
```

Building from source needs Go 1.26.11 or later:

```bash
go install github.com/anthropics/anthropic-cli/v2/cmd/ant@latest
```

**2. If you built from source, check your `PATH`.** Go puts the binary in `$(go env GOPATH)/bin`. Add that directory when it is missing:

```bash
export PATH="$PATH:$(go env GOPATH)/bin"
```

**3. Decide which workspace you need.** The access token you are about to receive covers a single workspace in your organization, so ask your team which one the project uses.

**4. Sign in.**

```bash
ant auth login
```

The command opens your browser. On a first sign-in you pick an organization, a step that appears only if you belong to more than one, and after that a workspace.

**5. Know what was saved.** The `ant` CLI keeps an access token on your computer for the workspace you picked. You did not create an API key, and there is none to copy into your project.